When reducing the cost of a Claude prompt, the first pass should look for lines that cause redundant actions, and word-trimming comes later. The ordering follows from measurement. Add up every other cost-adding prompt pattern that was measured, and the total is only about half of what two action-triggering instructions cost as a pair. Those two were "verify twice" and "be maximally thorough".